A wine importer's developer tried two ways to add a cellar-stock token for Claude. First she reordered the hosts of an existing entry, then she narrowed the paths. One attempt or the other returns a conflict, depending on which team's setup she targets.

In the Claude Tag API (beta, for Claude Enterprise organizations only), credentials belong to a Bundle, and adding or updating one returns `409` for two overlaps inside that Bundle:

1. Another credential that isn't read-only has exactly the same hosts and path prefixes. Order is ignored, so shuffling the lists doesn't help, but different prefixes do.
2. A read-only credential, one with `read_only` set to `true` that people change in claude.ai, already covers a host that the new one covers. Paths make no difference here.

`GET /credentials` on the Bundle returns each credential's `allowed_hosts` and `read_only`, which shows the case that applies.